Atlassian's Rovo MCP Server presents its tools to Claude in two ways. A core set is visible directly, and it covers Jira, Confluence, Loom, Rovo Search and Teamwork Graph. Further tools are not part of that core set, but Claude can discover them on demand; these additional tools are for Bitbucket, Goals, Projects, Teams, Focus and Talent.